The owner of a small furniture workshop has scattered sales figures, a rough notion for a new product line, and a pricing problem he never gets to. He wants to know which of these an AI tool is meant to handle.

Anthropic's Claude product overview page lists three ways to give Claude more, and each of his needs matches one.

"Take tasks off your desk" covers mining data, pulling information together and making a first draft, which fits the sales figures.

"Turn ideas into something real" covers bringing in a half-formed idea and getting back a polished deck, a working prototype, a financial model or an editable draft, which fits the product line.

"Extend what you can do" covers building on ideas, clarifying problems, uncovering insights, expanding logic and taking on work the user couldn't get to before, which fits the pricing problem.